**Tool edits on an agent apply to all its sessions immediately, right? I trimmed the tool list during a pause on self-hosted Claude Managed Agents.**

That assumption is mistaken. A session that already exists keeps the tools that it started with, regardless of later changes to the agent. After you unpause, those older sessions would still have the tool that you removed.

You have two options for each existing session. The first is to update the session's own tools, and to do so while the agent's `status.type` is `paused`. The second is to archive the session. Archiving can't be undone and the session can lose its `/workspace` files, so follow the sandbox stop steps and copy the files before you choose it.